**Q: I assume the company description in Anthropic's privacy-legal plugin lists every major privacy law, just to be safe. Is that how it works?**

No. In the "Who we are" section of the practice profile template, which the privacy-legal plugin's cold-start interview fills in, the regulatory footprint line offers GDPR, CCPA and HIPAA as examples and says to "only list what applies".

That section also records the type of company (such as B2B SaaS, consumer app or platform), whether it is primarily a controller, a processor or both and for whose data, and the regions where data lives. It notes the size of the privacy team, the name of the DPO (data protection officer) or "no formal DPO", the escalation contact, and any open regulatory matters. The plugin is part of the claude-for-legal GitHub repository.